**Why first evaluation outputs run long**

Wordy responses in a first evaluation run are a likely result when the prompt says nothing about output format. Claude Academy's "Claude with Amazon Bedrock" course anticipates this for its Python evaluation pipeline, where the template only asks Claude to solve a task and then supplies it. The course accepts the extra length at the start and improves the wording as the evaluation is iterated on. The unconstrained template in question sits inside the `run_prompt` function:

```python
    prompt = f"""
Please solve the following task:

{test_case["task"]}
"""
```